**Q: Checking my notes on the applying-brand-guidelines skill in Anthropic's claude-cookbooks repo: large text is allowed lower contrast than body text, right?**

Yes. The accessibility standards in the skill's sample REFERENCE.md, which describes the made-up Acme Corporation brand, set a minimum color contrast ratio of 4.5:1 for body text and a lower minimum of 3:1 for large text.

The same standards name the text color for two backgrounds. On a white background, text should be Acme Navy (#003366). On a blue background, text should be white (#FFFFFF).